Every time Luis starts his tutoring agent, he pastes a file of notes about the student into the opening message, then updates the file by hand afterwards. He would like the agent to read and write such notes itself.

In Claude Managed Agents on Amazon Bedrock (beta), the memory toolset gives an agent the memory tools, through which it reads and writes the memory stores attached to its session. Luis adds one entry to `tools` in his Create Agent request (`POST /anthropic/v1/agents`):

```json
{
  "tools": [
    {"type": "memory_toolset_20261030"}
  ]
}
```

An entry with `type` alone enables every memory tool with the `always_allow` permission policy, and that includes the tools that write and delete. The entry is not enough by itself. The session must have a `memory_store` resource, and the writing tools need a store attached `read_write`.